A team standup, a regular stakeholder update and a leadership strategy review each call for a different kind of marketing report. Standups get a weekly report in quick-scan form, stakeholders get a standard monthly report, and leadership gets a Quarterly Business Review, or QBR. These three cadence-based templates come from the performance-report skill, run with `/performance-report`, which is part of the marketing plugin that Anthropic publishes in its anthropics/knowledge-work-plugins repository on GitHub.